Among the plugins in the Claude marketplace on claude.com that carry the label "Anthropic verified" is one with Zscaler in its name. A reader who opens the path /marketplace/plugins/zscaler-mcp-server on claude.com finds that label on the page, next to a "View source" link for the plugin's source. The plugin listed there is called Zscaler MCP Server.